A general counsel has received a suggestion for a community-built contract tool. She wants the possible next moves laid out, but she doesn't want the decision made for her.

The related-skills-surfacer skill, in the legal-builder-hub plugin of Anthropic's claude-for-legal repository, tells Claude to close with a next-steps decision tree, a set of options defined in the `## Outputs` section of CLAUDE.md. The tree has five default branches: draft the X, escalate, get more facts, watch and wait, and something else. The skill calls them "a starting point, not a lock-in" and tells Claude to customize the options to what it just produced, which here is a skill suggestion. The choice among the branches stays with her, as the skill's own wording makes explicit: "The tree is the output; the lawyer picks."